`"status": "failed"` on a `tool_result` block is how an application ends an async tool call (a call run in the background on the Claude Messages API) that it has stopped. The block carries the stopped call's `tool_use_id`, and its content begins with whatever identifies the work. In Anthropic's Python tutorial that identifier is the package name, followed by a fixed sentence:

```python
stopped_text = (
    "This tool call was stopped before it finished. Its outcome is unknown."
)
result = {
    "type": "tool_result",
    "tool_use_id": tool_use_id,
    "content": f"{packages[tool_use_id]}: {stopped_text}",
    "status": "failed",
}
```

Here `packages` maps each running call's ID to its package name.